Suppose a team wants an agent to run as an hourly monitor, without anyone creating a session by hand each time. Claude Managed Agents (beta) covers this by putting the agent on a recurring cron schedule, where every firing produces its own session autonomously. Nightly triage and weekly compliance scans fit the same pattern, since their timing is known in advance. The feature that does this is called a scheduled deployment.